# Upgrade checklist: simplifying a third-party Claude Desktop configuration

Use this list when a third-party (3P) deployment of Claude Desktop moves to v2.16120.0 or later from a version older than v2.9939.2. Each item is optional.

- [ ] **OIDC resource identifiers.** If the identity provider names the resource with an identifier such as an AD FS relying-party identifier (`urn:…`), enter it in `inferenceIdpOidc.resource`. Version 2.9939.2 (2026-09-24) added support for identifiers that carry their own scheme and are not web addresses, and the app sends them exactly as written. Existing gateway configurations received the same support in `inferenceGatewayOidc.resource`. URLs and values without a scheme kept their earlier behavior.

- [ ] **Marketplace credentials.** If a `url` marketplace in `allowedPluginMarketplaces` authenticates with HTTP headers, have its `credentialHelper` print them as a JSON object. Version 2.9939.2 added this output form, which matches what `headersHelper` prints for a managed MCP server. The app sends those headers on every request to that marketplace. Helpers that print a token or credential lines continue to work.

- [ ] **Unused firewall entries.** Consider removing `a-api.anthropic.com` and `a-cdn.anthropic.com`. Version 2.16120.0 (2026-09-29) took them off the network requirements list under nonessential telemetry, because the app had made no contact with them since 2.110.0. Keeping the rules does no harm.

Before relying on the first two items, confirm that every computer runs v2.9939.2 or later.